**How do I see 5-minute versus 1-hour cache writes in Claude's usage data?**

*For cost tracking I need prompt cache writes split by lifetime. `cache_creation_input_tokens` is just one number. Where's the breakdown?*

Look at the `cache_creation` object inside the response's `usage`. It separates tokens written to the cache by duration:

```json
{
  "usage": {
    "input_tokens": 2048,
    "cache_read_input_tokens": 1800,
    "cache_creation_input_tokens": 248,
    "output_tokens": 503,
    "cache_creation": {
      "ephemeral_5m_input_tokens": 148,
      "ephemeral_1h_input_tokens": 100
    }
  }
}
```

`ephemeral_5m_input_tokens` counts writes with the 5-minute lifetime, and `ephemeral_1h_input_tokens` counts writes with the 1-hour lifetime. Their sum is the top-level `cache_creation_input_tokens`: here, 148 + 100 = 248. Adding the total to the two parts would count the same Claude API cache writes twice.